**How Claude Code reads a web page**

When Claude Code needs information from a web page, what Claude usually receives is an answer rather than the complete text. Claude formulates a question, another model call reads the page, and the reply to that question comes back. This holds for most pages, whether you pasted the link yourself or Claude picked it up, for example from WebSearch results. The built-in tool that performs this lookup is named WebFetch.